Anthropic's guide "The Founder's Playbook: Building an AI-Native Startup" says security and compliance are no longer deferrable at the Launch stage. Compliance requirements that didn't apply to a prototype do apply once a startup handles customer data, processes payments or sells into regulated industries. The guide recommends a systematic security and compliance review before production scale arrives, not after, and says everything that surfaces should be treated as a required remediation rather than a suggestion.